**Q: My Claude skill has the line "Validate the data before proceeding." That's clear enough, isn't it?**

Anthropic's guide to building skills for Claude uses that exact sentence as its example of a bad instruction under the practice "be specific and actionable". The good version supplies the precise command and spells out common failures along with their fixes:

```markdown
Run `python scripts/validate.py --input {filename}` to check data format.
If validation fails, common issues include:
- Missing required fields (add them to the CSV)
- Invalid date formats (use YYYY-MM-DD)
```

The rewrite says which script to run and with what argument. It also says what to do when the check fails: add any missing required fields to the CSV, and put dates in YYYY-MM-DD form.